**Everyone says an exported API key beats profiles in `ant`. So will `print-credentials --access-token` hand me my API key back?**

It won't. A set `ANTHROPIC_API_KEY` does take precedence over profiles when the Anthropic CLI (`ant`) authenticates a request (from `ant` 2.17.0, a profile passed with `--profile` is the exception), but it doesn't override credential printing. `ant auth print-credentials --access-token` always reads the profile that you named, or the active profile if you named none, and prints that profile's OAuth token. A profile is the saved login that `ant auth login` creates.

You also don't need a separate refresh step beforehand. If the profile's token needs refreshing, `print-credentials` refreshes it before printing.